The `switch (event)` block in the webhook example of the Zoom plugin for Claude (anthropics/knowledge-work-plugins) covers four Zoom events, and only for meetings being tracked: `meeting.started`, `meeting.ended`, `meeting.participant_joined` and `meeting.participant_left`. When a meeting ends, its ID is removed from `trackedMeetings`, the set of followed meetings. Comments mark the join case as the place to track attendance and the leave case as the place to update it.

```javascript
case 'meeting.ended':
  console.log(`🏁 Meeting ended: ${payload.object.topic}`);
  // Handle meeting end, cleanup
  trackedMeetings.delete(meetingId);
  break;
```